`sc-localization-rollout` is a skill in Search Console Skills, the plugin that Automations.app offers in the Claude marketplace. It is described as preparing an opportunity matrix that covers country, language and page locale. The matrix is intended for multilingual SEO (search engine optimization) investment. The skill draws on Search Console and on approved business context.